**The lasting fix for the history-editing 400**

The history-editing 400 on the Claude API ("The block is bound to a different conversation"), returned by models such as Claude Opus 5.6 and Claude Fable 5.2, has two recoveries and one lasting fix. A failed request is recovered by stripping thinking blocks, or by resending with `prefix_mismatch_behavior: "drop_block"` under beta `thinking-binding-controls-2026-08-01`. After that, the harness, meaning the application code that assembles each request, should be changed so it stops editing the system prompt, the tool list and earlier messages.